**`{type: "auto"}` and the placement of tool instructions**

`tool_choice: {type: "auto"}` doesn't force a tool call, so on Claude Fable 5.2 a written instruction does the job of asking for one. Ordinarily that instruction sits in the `user` turn. The placement changes when the application can't proceed without the call: then it belongs in a `role: "system"` message inserted partway through the conversation. Such mid-conversation system messages exist only on some platforms, so this second placement depends on the platform supporting them.